**Get Google-Managed Data Controls with curl**

Get Google-Managed Data Controls is a Claude API endpoint that returns a user profile's encryption keys and storage buckets for Claude on Google Cloud's Agent Platform, with each region's status. It is in beta, and requests must send `google-managed-data-controls-2026-09-01` in the `anthropic-beta` header. In this curl request, `$USER_PROFILE_ID` holds the profile's `uprof_...` ID:

```bash
curl https://api.anthropic.com/v1/user_profiles/$USER_PROFILE_ID/providers/google/data_controls \
    -H 'anthropic-version: 2026-10-21' \
    -H 'anthropic-beta: user-profiles-2026-09-04,google-managed-data-controls-2026-09-01' \
    -H "Authorization: Bearer $ANTHROPIC_API_KEY"
```